**Q: Starting from a blank document in pdf-lib, is `[595, 842]` the right size to pass for an A4 page?**

Yes. The PDF skill reference in Anthropic's anthropics/skills repository uses `pdfDoc.addPage([595, 842])` for A4 when it builds a PDF from scratch. The setup creates an empty document, embeds the fonts it will draw with, adds the page and reads back its dimensions:

```javascript
import { PDFDocument, rgb, StandardFonts } from 'pdf-lib';

const pdfDoc = await PDFDocument.create();
const helveticaFont = await pdfDoc.embedFont(StandardFonts.Helvetica);
const helveticaBold = await pdfDoc.embedFont(StandardFonts.HelveticaBold);

const page = pdfDoc.addPage([595, 842]); // A4 size
const { width, height } = page.getSize();
```

Both `PDFDocument.create()` and `embedFont()` are awaited. The `width` and `height` values from `page.getSize()` are then available for positioning text and shapes.